**Q: While streaming a response in Java, can I see roughly how many tokens Claude's thinking is using before the response finishes?**

Yes, through the thinking-token-count beta. The Anthropic Java SDK added support for it in version 2.34.0, released on 2026-05-21. The beta provides estimated tokens in thinking block deltas, the incremental pieces of a thinking block that arrive during streaming. Three conditions apply. The figures are estimates, they appear in the deltas when streaming, and the feature was released as a beta. Your project needs version 2.34.0 or later of the Java SDK for this support.